**`mcp_server_url` on a vault credential**

`mcp_server_url` is the field that ties a vault credential to an MCP server in Claude Managed Agents, where vaults (stores of registered third-party credentials) handle MCP authentication. Its value must point at the same server as the agent's `mcp_servers[].url`. Both URLs are normalized before they are compared.

- Ignored in the comparison: host case, a default port, a trailing slash.
- Treated as a different server: a different path, a different subdomain, a non-default port.

```
credential: mcp_server_url   must match   agent: mcp_servers[].url
```